Claude Code managed settings on a developer's computer (a `managed-settings.json` file, a macOS MDM profile, or a Windows registry policy) cause Claude Code in the terminal and in VS Code to ignore the Enterprise Admin Console completely. One setting is enough, even something as small as a proxy variable. The exception is when the managed settings name the organization. Administrators of Claude Desktop third-party (3P) organizations should note that the Claude Desktop configuration profile and registry policies under `HKCU` don't count as managed settings for this rule.